Where does the `client_id` value in a request to `auth.claude.com` come from? In Claude Platform OAuth (beta), it belongs to a registration in your Claude organization that also holds your product's name, logo, homepage, and redirect URIs. That registration is your OAuth app. If the pushed authorization request or token endpoint doesn't know the client ID, it answers with `invalid_client`.